An engineering manager, Olu, has told his team to strip their Claude Code project instructions to the bone, reasoning that every extra line is billed with every message. His company is a Claude for Enterprise customer, and developers complain that useful rules are being deleted.

Olu can relax the rule. Because Claude Code applies prompt caching to `CLAUDE.md`, the markdown instruction file read at session start, a sizeable file costs Enterprise customers full tokens once per session, plus once after any idle gap long enough for the cache to expire. It does not cost full tokens once per message. In the Enterprise usage dashboard, Olu will see the file's footprint almost entirely as cache-read tokens rather than standard input tokens.

A lean `CLAUDE.md` still matters for context-window space and signal-to-noise, but his team need not ration lines purely to control per-message spend.